A veterinary technician keeps telling Claude the same background about her shifts and her evening course. She has heard that Claude can carry such details from one conversation to the next, but she cannot tell where the switch is or where to look at what has been kept.

Both are in one place: Settings > Memory. Anthropic's announcement of August 25, 2026 directs users there to turn Claude's memory on and control what Claude remembers. Under Topics in Memory settings, she finds a list of short files holding everything Claude remembers, and she can read, edit, or delete each one. Memory settings is also where she can turn on sensitive topics, like health or beliefs, which Claude does not store by default. The memory she manages there is the same one used in chat and in Claude Cowork.